**Where the April 15, 2024 consumer terms changes were summarized**

A person who wants a short account of what Anthropic changed in its Consumer Terms of Service on April 15, 2024 can find one in the Claude Help Center. The revisions that became effective on that date were outlined in a support article there, as a brief list of key changes rather than the complete legal text. That article carries the title "Terms of Service Updates."